To show what a repaired cold email looks like, Anthropic's small-business plugin takes an invented example from an HVAC business owner and cuts it by more than half. The new version starts on a real fact, replaces general credentials with a specific claim about comparable customers, asks "Worth 10 minutes Thursday?" and drops all banned phrases. It sounds like the fictional owner because it keeps his greeting, sign-off, sentence length and his phrase "straight answer." This before-and-after pair is the worked rewrite in the outreach-composer skill's Slop Test.